Sam maintains a support chatbot for a garden-supply store and has a phone reminder set for every Monday: check how much Claude API money is left and top it up by hand. Twice the reminder came too late, and the bot went quiet because an organization that runs out of prepaid credits can't call the API until it adds more.

Auto-reload in the Claude Console replaces that reminder. It purchases additional usage credits automatically when the credit balance falls below a threshold that the organization sets. Sam chooses two numbers on the Billing page, in the Credit balance section: the balance that triggers a purchase and the balance to reload to. After that, a drop below the threshold leads to a purchase without anyone logging in. Like all Console credit purchases, these are non-refundable.